**Cookbook recipe: hand a half-written Claude answer to a second model**

**Problem.** A Messages API request from your Python code is refused partway through, after the model wrote some text and ran server tools. You want another model to finish the answer.

**Solution.** Use fallback credit (beta). Its token does two jobs: it lowers the price of the retry, and it can let the second model complete the partial response. Send every request through one function:

```python
def send(model, messages, token=None):
    return client.beta.messages.create(
        model=model,
        max_tokens=1024,
        cache_control={"type": "ephemeral"},
        messages=messages,
        fallback_credit_token=token or anthropic.omit,
        betas=["fallback-credit-2026-07-01"],
    )


def continuation(content):
    blocks = [block for block in content if block.type != "tool_use"]
    if blocks and blocks[-1].type == "text":
        blocks[-1] = blocks[-1].model_copy(update={"text": blocks[-1].text.rstrip()})
    return {"role": "assistant", "content": blocks}
```

After a refusal, with `details = response.stop_details`:

```python
if details.fallback_has_prefill_claim:
    messages = [*messages, continuation(response.content)]
response = send("claude-opus-4-8", messages, details.fallback_credit_token)
```

**How it works.** In `send`, `anthropic.omit` stands in when no token exists, so the same function serves the original request and the retry. It uses the beta client method and sets `cache_control` at the top level.

In `continuation`, tool calls without a result are dropped by excluding `tool_use` blocks. If a `text` block is then last, it is replaced by a copy with trailing whitespace removed. The remaining blocks become one assistant message, placed last in `messages`.

**When it applies.** Append the message only if `fallback_has_prefill_claim` is `true`. The fallback model then carries on from the refused content, and completed server tool calls aren't repeated. If server tools have run and the flag is `true`, continuing is the only way that the token works.